`"modified"` is the `operation` recorded on a memory version, an immutable snapshot in a Claude Managed Agents memory store (public beta), when an existing memory changes. A `memories.update` call triggers it by changing `content`, `path` or both, so a rename counts. An agent-side write triggers it too: a store attached to a session is mounted as a directory that the agent edits with file tools. This Python rename yields a `"modified"` version:

```python
client.beta.memory_stores.memories.update(
    mem.id,
    memory_store_id=store.id,
    path="/archive/2026_q1_formatting.md",
)
```